Supporting more than one tool, answering parallel calls and catching tool failures all take hand-written code in the middle rings of the Claude API tutorial "Build a tool-using agent". None of that plumbing survives to the last ring. There, the calendar agent's tools become plain functions, and an SDK abstraction runs the loop and returns the final message. That abstraction is the tool runner, reached through the SDK's beta namespace: `client.beta.messages.tool_runner()` in Python and `client.beta.messages.toolRunner()` in TypeScript.